Memory stores yes, custom tools no: that is the feature support of Claude Managed Agents (beta) sandboxes deployed as one Kubernetes pod per session with Anthropic's Helm chart. The memory store support applies with the default sync settings. Check your agent against both points before choosing this chart, `cma-sandboxes`, whose pods run the worker from the `ant` CLI.